**Am I right that plan mode in VS Code now asks me to approve a command, rather than refusing it, when Claude Code can't run a safety check on it?**

Yes, with one condition. Claude Code 2.1.332 changed plan mode so that it asks for approval instead of refusing when no auto mode safety check can judge a command. The change covers both VS Code and the desktop app's Code tab. The condition concerns how you reached the plan: it applies to plans entered from Manual mode or from Accept edits mode. In those cases, a command that previously would have been refused now comes to you for a decision.